Amazon Bedrock is outside Access Transparency, the Claude Platform feature that reports human access to customer content by Anthropic personnel as `anthropic_access` events. Bedrock is classed as partner-operated, as is Claude Models on Google Cloud (Google managed), and customers of either should refer to the transparency controls that the platform itself provides. Microsoft Foundry is a third cloud surface without the feature: Access Transparency is not available there.